A public library's reading-recommendation agent tidies its own notes on popular series. The developer wants a monthly report with three counts (notes added, notes edited, notes removed) and assumes that removals leave no trace and must be inferred by comparing lists.

In Claude Managed Agents (beta), removals are recorded too. Each mutation in a memory store, the persistent memory that survives across sessions, produces a memory version, which is an immutable snapshot. A version's `operation` is one of `created`, `modified` or `deleted`, matching the three counts. ListMemoryVersions accepts `operation` as a filter that selects one kind of change:

```
GET /v1/memory_stores/{memory_store_id}/memory_versions?operation=deleted
anthropic-beta: agent-memory-2026-07-22
```

Repeating the request with `created` and `modified` gives the other two groups, and `created_at_gte` and `created_at_lte` limit each to the month. That beta header replaces `managed-agents-2026-04-01` here, and sending both returns a 400.